**We used our gateway's "append" action for the Claude for Government tenant header and everything works fine in testing. Any reason to change it?**

Yes, change it. With append only, normal traffic behaves correctly, which is why this mistake is easy to miss. The trouble appears when a client sends its own `Anthropic-Allowed-Tenant-Ids` header: the server can then receive the client's value along with your allowlist. Depending on how your appliance merges them, the client either bypasses the tenant restriction or has its requests fail. The appliance must strip the incoming header before writing its own. Choose the "set" or "overwrite" action that most secure web gateways provide, which removes and replaces in a single step, instead of "append" or "add".